**`--output-format json` and `stream-json` escaping**

`--output-format json` and `stream-json` are Claude Code output formats whose string escaping changed in version 2.1.311, released October 26, 2026. DEL, C1 control characters and Unicode format characters inside strings began to be written as `\uXXXX` escapes. The change affected how the output is written, and parsed values stayed unchanged.

```
--output-format json
```